**Token upkeep in the plugin-dev server types reference**

`server-types.md`, a reference in the mcp-integration skill of the plugin-dev toolkit, includes advice on maintaining the tokens that authenticate Claude Code plugins to Model Context Protocol (MCP) servers. Under "Token Management" it gives three such instructions: "Rotate tokens regularly", "Implement token refresh" and "Document scopes required". They sit in the same list as the rules against hardcoding tokens and in favor of environment variables. The toolkit is published in the anthropics/claude-plugins-official repository on GitHub.